**Next-step hints vanish after a heavy day of work**

After hours of refactoring a billing service with Claude Code, Hana notices that the proposed next prompts she normally accepts with `Tab` have stopped. Her account is nearly out of its usage allowance, but she still has some left and wants the hints until the end.

Claude Code skips prompt suggestions when an account is close to or at its usage limit. To keep that skip from applying until the limit is actually reached, Hana sets the `CLAUDE_CODE_ENABLE_PROMPT_SUGGESTION` environment variable to `true`:

```bash
export CLAUDE_CODE_ENABLE_PROMPT_SUGGESTION=true
```

The skip still applies once she hits the limit. Each suggestion is a short background request to the model her session uses, and it counts toward her plan's usage limits or her API costs. It consists mostly of cache reads plus a few output tokens.